Two colleagues try to block a plugin service in Claude Desktop on 3P (third-party deployment) and get opposite results. Ana typed just `*.example.com/*`, and nothing was blocked. Ben identified the server by name, and every plugin lost its remote MCP servers.

Both were editing `deniedPluginMcpServers` (since version 2.16120.0), whose entries take this form:

```json
{"serverUrl": "https://*.example.com/*"}
```

`serverUrl` is required and accepts `*` wildcards. Ana's entry failed because a pattern with no scheme matches nothing. Ben's entry used `serverName`, and entries in other forms like that one are reported and block all remote plugin servers.

The correct pattern has limits too. The example above does not match `http://` addresses, `wss://` addresses or `example.com` itself, so those need patterns of their own. Claude Code managed settings usually win over this key without `parentSettingsBehavior: merge`.